The function that reads fuel levels for a car rental company lives on the company's own servers. Its developer wants Claude to script many such reads and wonders who actually runs that function once Claude's code is in a sandbox.

Under programmatic tool calling on the Claude API, the developer's application still supplies every tool result. Claude writes Python code and runs it in a sandboxed container through the code execution tool, version `code_execution_20260120` or later. When the code calls the fuel-level tool as a function, execution pauses and the API returns a `tool_use` block. The code continues only after the application provides the result.

So the rental backend keeps a handler that reads the `tool_use` block, runs the real lookup and sends back a `tool_result`. This applies on models that support the feature, such as `claude-sonnet-5-6`.